**Onboarding memo: your first request with Claude's text editor tool**

Welcome to the team. Our file assistant starts from this call to the Claude Messages API, written with the Python SDK:

```python
client = anthropic.Anthropic()

response = client.messages.create(
    model="claude-opus-5-6",
    max_tokens=1024,
    tools=[
        {
            "type": "text_editor_20250728",
            "name": "str_replace_based_edit_tool",
            "max_characters": 10000,
        }
    ],
    messages=[
        {
            "role": "user",
            "content": "Can you fix the syntax error in my code?",
        }
    ],
)

print(response)
```

You will notice that the `tools` entry is short. Anthropic defines the schema of the text editor tool, so our entry needs only the type `text_editor_20250728` and the name `str_replace_based_edit_tool`. Copy both strings exactly.

The third key is a choice we made. `max_characters` is optional and governs truncation when large files are viewed. Two conditions come with it. It is compatible only with `text_editor_20250728` and later versions of the tool, and the cutting is our job: whenever our code runs a `view` command (Claude's request to read a file or list a directory), it must shorten the file contents to the configured length, here 10000 characters, before sending them back.

Look at the prompt as well. It names no command. An opening request needs just the tool and a user message that might call for examining or modifying files. From there, claude-opus-5-6 works out what it has to look at, and the response contains a `tool_use` content block holding a `view` command for our code to run.